**Predicting a 400 when turning thinking off in the Claude API**

A Claude API request that turns thinking off can fail because the model returns a 400 for that thinking type. The Models API (`GET /v1/models`) marks such a type false in precisely this case. The request can also fail for an unrelated cause while the type is marked true, for instance an effort level that the model disallows with thinking off. A model with no thinking support shows true for `disabled`. The entries that follow the 400 rule are `disabled` and `between_tools`, under `capabilities.thinking.types`.